A gallery sold a sculpture that an artist had only lent it for display, then kept the money. The artist's lawyer has to lay out what must be proved against the gallery. Conversion is the template that fits in the claim-chart skill of Anthropic's litigation-legal plugin, and its baseline comes from Restatement (Second) of Torts § 222A. There are three elements:

1. Plaintiff's ownership or right to possession of the property at the time of conversion
2. Defendant's wrongful act (exercise of dominion inconsistent with plaintiff's rights)
3. Damages

Timing matters under the first element, since the artist's ownership or right to possession is measured at the time of conversion. The three elements are a baseline only. The pattern jury instruction or governing statute in the lawyer's jurisdiction controls, and the list is confirmed before any evidence is mapped.